**Q: The AI summary of a Zoom Phone call must live under `/phone/users/` like the other per-user call endpoints. Can I build the path that way?**

No. This endpoint of the Zoom Phone API uses the singular `/phone/user/`:

```
GET /phone/user/{userId}/ai_call_summary/{aiCallSummaryId}
```

Its operation ID is `getUserAICallSummary`, and it gets a user's AI call summary detail. It takes two path parameters, `userId` and `aiCallSummaryId`. The other per-user endpoints in the Call Logs tag, such as GET `/phone/users/{userId}/call_logs`, use the plural `/phone/users/`. Both spellings appear this way in the Phone API reference of the Zoom plugin, the partner-built Claude plugin in Anthropic's knowledge-work-plugins repository.